Every feature of an online math tutoring service, from hints to grading to practice sets, shares one Anthropic SDK client object. The maintainer has started pasting the same "if declined, try another model" block around each call and would rather configure it once.

Client-side fallback is the Claude Platform option for that. It is meant for apps that use the SDK and want one setting on the client. When a request ends in a refusal, the response that the Claude API returns after a safety classifier declines it, the same request is sent to another model.

Two trade-offs come with it. Client-side fallback is in beta, and each retry is another request. A team that wants the retry to happen inside a single request would choose server-side fallback, also in beta, where only permitted models can be named.